Someone at a board-game publisher reworded the instructions that Claude follows when answering rules questions, and now nobody can say who changed what or recover last month's text. The files sit on one designer's laptop.

These instructions form an Agent Skill, and a Skill is a directory: a `SKILL.md` file together with any bundled files. That shape maps naturally onto a folder tracked in Git, so the recommended home for Skill directories is a Git repository.

Moving the folder there gives the publisher three things. History tracking records each edit. Code review through pull requests puts a second reader in front of a change, which suits the rule that Skill authors should not be their own reviewers. Rollback capability brings an earlier state back. Deployment remains a separate step, done by uploading the Skill through the Skills API for workspace-wide access.